**I'm the admin for Claude Desktop on 3P. How do I get a connector into everyone's app?**

Provide it as a managed MCP server, meaning an MCP (Model Context Protocol) server that you, the administrator, supply to users. In Claude Desktop on third-party (3P), giving users a connector involves three tasks: add the managed MCP server, set up its sign-in, and allow MCP Apps. Telling people to add a remote server themselves in settings won't work, because users of Claude Desktop on 3P can't add remote MCP servers from the app's settings. A managed MCP server also takes precedence over your organization's plugins and over anything that users add.